`search-strategies.md` is a reference file belonging to the discover-brand skill in Brand Voice, Tribe AI's plugin for Claude Cowork. Titled "Search Strategies by Platform", it lists query patterns and tips for finding brand materials, organized one platform at a time. The platforms it covers include Notion, Atlassian Confluence, Box, Google Drive, Microsoft 365 (SharePoint and OneDrive) and Slack. The file sits at `partner-built/brand-voice/skills/discover-brand/references/search-strategies.md` in the anthropics/knowledge-work-plugins GitHub repository.